**Pilot plan: evaluating a support chat assistant on Claude Sonnet 5.6**

*Background.* Our support assistant calls the Messages API and currently runs without thinking. Claude Sonnet 5.6 (`claude-sonnet-5-6`) cannot turn thinking off, and thinking costs both time and output tokens. Anthropic advises moving coding, agent, document and classifier workloads to this model, but chat and support workloads are to be tested first because replies can start later. This pilot is that test.

*Setup.* We raise `max_tokens` by about 1,024, the allowance for chat and support at `low` effort. Classifiers use the same figure. The 16,000 or so added for coding, agents and documents does not apply to us. Should the limit ever exceed 21,333, the SDK would require us to stream the response.

*Stage 1: `low` effort.* We send `output_config={"effort": "low"}` and record how long replies take to begin. At this level Claude Sonnet 5.6 thinks less and may skip thinking when a request is simple. It also does less checking of its own work, so reviewers grade a sample of answers. If speed is acceptable, the pilot ends here.

*Stage 2: prompt changes.* This stage runs only if stage 1 is too slow. We prompt the model to think less. Quality can drop as a result, most of all on tasks that need reasoning, so the graded sample includes multi-step customer questions.

*Stage 3: fallback model.* If neither stage is fast enough, we use Claude Sonnet 5.5 with thinking off. That model takes a different value from the `"disabled"` setting used on models such as Claude Sonnet 5:

```python
client.messages.create(
    model="claude-sonnet-5-5",
    max_tokens=4096,
    thinking={"type": "between_tools"},
    messages=[{"role": "user", "content": "..."}],
)
```